Once a rider upgrades to a premium plan inside a bike-share chat on Claude Sonnet 5.6, `reserve_bike` should accept a bike type. The developer's workaround is a second tool, `reserve_bike_v2`.

Under beta header `inline-tools-2026-09-15`, the original can be redefined in place. The app appends a system message with a `tool_addition` block whose `tool` is a `tool_definition`. From that point on it replaces the earlier definition of that name, and `tools[]` stays as first sent:

```python
{"role": "system", "content": [
    {"type": "tool_addition", "tool": {"type": "tool_definition", "definition": {
        "name": "reserve_bike",
        "description": "Reserve a bike of a chosen type",
        "input_schema": {"type": "object", "properties": {"bike_type": {"type": "string"}}},
    }}},
]}
```

This works on the Claude API, Claude Platform on AWS, Claude Models on Google Cloud (Anthropic managed) and Microsoft Foundry. During the beta, the computer use and browser use tools can't be defined inline; declare them in `tools` and add them by reference.